**How the agent gets its proxy**

The agent in Claude Desktop on 3P, which is the Claude Code engine, does not read the OS proxy settings itself. When a session starts with no proxy-related configuration, the app asks the OS which proxy applies to the inference endpoint. That endpoint is the gateway URL, or the provider endpoint for Google Cloud's Agent Platform, Amazon Bedrock or Microsoft Foundry. If the OS answers with an `http://` or `https://` proxy, the app hands that one proxy to the agent as `HTTPS_PROXY` and `HTTP_PROXY`, and sets this exclusion list:

```
NO_PROXY=localhost,127.0.0.1,::1,.local
```